**Writing the onboarding runbook for a new automation hire**

At a grocery wholesaler, new engineers lose a day discovering what they lack before they can script which hosts Claude may contact. The team lead decides to write it down.

The work uses domain entries, the allow and block rules in a Claude Tag Bundle, through the Claude Tag API (beta, Claude Enterprise organizations only). Beyond the API's general prerequisites, the runbook needs three lines:

1. **Key and scopes.** `ANTHROPIC_API_KEY` holds an Enterprise Admin API key. Reading takes `read:claude_tag`, and making changes takes `write:claude_tag`.
2. **Bundle ID.** Find the Bundle and note its ID, which begins with `capp_`.
3. **Attachment.** Attach the Bundle to each channel or workspace where its entries should apply.

An engineer who only audits entries needs the read scope, while one who adds or removes entries needs the write scope.